Chat, Chat + Code, and Claude Enterprise are the three seat types on usage-based Claude Enterprise plans. Both Chat + Code and Claude Enterprise include access to Claude Code. The Chat seat type does not. Administrators on these plans should make sure that every user who needs Claude Code holds a seat type that includes it.